An amount in a Xero month-end close packet should look like `AUD 12,400`, with the organisation's currency code in front. A bare `$` is never to be used, and the instruction covers each amount in the packet. Claude receives this direction from month-end-prep, a skill in Anthropic's Small Business plugin, whose Xero reconciliation reference points to `shared/currency-and-locale.md` as the place where the rule is kept.